**Users signing in from Claude Desktop on 3P get a message that their browser couldn't be verified. Is their browser broken, or is it us?**

Check your firewall first. The sign-in and approval pages of both claude.ai and Claude Console, which Claude Desktop on third-party (3P) relies on for Import from claude.ai and **Sign in with Claude Console**, run a browser check loaded from `hcaptcha.com` and `*.hcaptcha.com`. On claude.ai, that check additionally depends on `captcha.claudeusercontent.com`. When one of the hosts that the check needs is blocked, sign-in or approval can fail with that message.

Separately, Cloudflare can check the browser before a page loads, from `challenges.cloudflare.com`, so allow that host too. The in-app **Egress** list may show none of them.